The File Uploads WG is a Model Context Protocol (MCP) working group that works on scoped file operations and filesystem-like resource semantics. The MCP roadmap places that work in Improved Primitives, the priority area that also names the Core Primitives Working Group. The Core Primitives charter lists the File Uploads WG as one of its two related groups, next to the Progressive Disclosure WG.